A platform administrator, Ruth, is about to give her company's agent dozens of packaged workflows, and she fears it will have to read all of them in full before answering anything. Agent Skills avoid that through progressive disclosure, meaning the agent pulls in more detail only as a task calls for it. Loading happens in three levels. Metadata comes first: each skill's `name` and `description`. Instructions come second: the body of `SKILL.md`, once that skill is activated. Resources come last: other files, loaded only when required. Skills should be structured to take advantage of this order, so Ruth asks her authors to put the working instructions in `SKILL.md` and the rarely needed detail in separate files that wait until a task needs them.